**The Claude Files API: an overview for Python developers**

An application that asks Claude several questions about the same document would ordinarily have to send that document with every call. The Files API removes the repetition. You upload the file a single time, receive an identifier, and then point to that identifier through the `file_id` field of a content block in any Messages API request that needs the file.

The feature has left beta. In the Anthropic Python SDK it lives at `client.files`, needs no beta header, and requires SDK version 0.124.0 or later. Code written during the beta period sent the header `files-api-2025-04-14`, and such code can be migrated off that header.

Two size limits apply. A single file can be as large as 500 MB, and an organization can hold 1 TB of files in total. Stored files stay available until someone deletes them or, if an optional expiry was set, until that expiry arrives.

Pricing separates storage operations from use. Uploading, listing and deleting files cost nothing. When a message includes a file's content, however, that content is billed as input tokens. A contract uploaded once and referenced in three separate requests therefore incurs no upload charge, while its content counts as input in each of the messages that use it.

Platform support is limited in one important respect: the Files API is not offered on Amazon Bedrock or on Google Vertex AI, so a design that depends on `file_id` references cannot be deployed through either of those two platforms.